**Organization UUID: where to find it for EFS key instructions**

The organization UUID that goes into `customer-key-setup.md`, the key instructions a platform sends its Enterprise Frontier Safeguards (EFS) customers, is shown on the organization settings page of the Claude Console (platform.claude.com/settings/organization). Copy the UUID and leave off the `org_` prefix. It must come from the organization that carries the customers' traffic on Claude Platform. The ID of the platform's internal organization is the wrong value. Paste it over each `<ORGANIZATION_UUID>` in the file.